Anyone planning to integrate Claude with Slack should set up Claude Tag, not the older Claude in Slack. The changeover happened on August 3, 2026, when Claude in Slack moved to the Claude Tag experience. There are two routes in: setting up Claude Tag fresh, or migrating from the earlier integration if the organization already had it. Availability is limited to the Team and Enterprise plans, where the feature carries a beta label.